**What exactly gets lost when a Slack channel is taken out of Claude Tag? I figured Claude just stops replying there until we want it back.**

More happens than that. Claude Tag is Claude acting as a teammate in Slack, and removing a channel from it deletes two things: the channel's sessions and the channel's memory. There is no undo, so "until we want it back" is the wrong model.

If your goal is only to control where Claude is on, look at the channel's `enabled` setting, which the Claude Tag API (beta, Claude Enterprise organizations only) can change. Whether Claude is on is a setting. Removal is a permanent deletion, so reserve it for channels whose sessions and memory you're prepared to lose.